The `server/` directory of Simple Chat App, a Claude Agent SDK demo in the GitHub repository anthropics/claude-agent-sdk-demos, holds five backend files:

```
server/
├── server.ts
├── ai-client.ts
├── session.ts
├── chat-store.ts
└── types.ts
```

`server.ts` is the Express server for REST and WebSocket. `ai-client.ts` is the wrapper around the Claude Agent SDK. `session.ts` handles chat session management, `chat-store.ts` provides in-memory chat storage, and `types.ts` contains the TypeScript types.